`stream: true` cannot be combined with `max_tokens: 0` on the Claude API, because the pair is rejected. This matters for the prompt cache keep-alive on Claude Fable 5.2, Claude Fable 5.1 and their Mythos counterparts, where the previous request is re-sent with `max_tokens: 0` to refresh a cached entry. Send that request with `stream` off. Streaming is a transport option rather than part of the cached prefix, so dropping it for one request costs nothing.